Every button and icon on Noor's product page wiggles a little, yet the page still feels flat. She is a front-end developer who asked Claude for "more animation" and now wants a better-aimed request.

The motion instruction in the Claude Cookbook's frontend aesthetics prompt (October 2025, shown with `claude-sonnet-5-5`) fits her case. It asks for animation for effects and micro-interactions, but it concentrates on high-impact moments. One well-orchestrated page load with staggered reveals, built with `animation-delay`, creates more delight than scattered micro-interactions.

The prompt also picks the tool by stack. For HTML it prioritizes CSS-only solutions, and for React it uses the Motion library when that library is available. Noor's page is plain HTML, so the CSS-only route applies. She appends the `<frontend_aesthetics>` prompt to her system prompt or CLAUDE.md file, which directs Claude toward one staggered page load.